Most of a mobile bike mechanic's bookings arrive by phone or WhatsApp, and she worries that a website would just sit there with no way for visitors to reach her. She also wants to know where written enquiries would end up.

Every site made with Instant Website by WeInc, a plugin in the Claude marketplace, has a contact form. Call and WhatsApp buttons are added as well, but only when the user gives their numbers, so the mechanic should tell Claude her phone and WhatsApp numbers if she wants those buttons. When a visitor sends a message, it is emailed to her as the site's owner, and it is also kept in her WeInc account.